**Q: If an `allow` confirmation appears in a Claude Managed Agents session's events, can I trust it and run the custom tool? Async tools are on and my client is Python.**

Not on its own. With async tools the agent's scripts call its tools, and a script holding certain credentials, such as a Developer API key, can confirm its own call. Keep a set of the call IDs your client approved. Refuse any `"ask"` custom call missing from that set, and send an error result for it.

```python
approved: set[str] = set()  # add call.id when this client allows a call

try:
    if call.evaluated_permission == "ask" and call.id not in approved:
        raise PermissionError("this client didn't approve the call")
    text, is_error = run_custom_tool(call) or "(no output)", False  # your code
except Exception as error:
    text, is_error = f"{call.name} failed: {error}", True
```

Then send `text` and `is_error` in a `user.custom_tool_result` event.